**Why a strong executor gains less from advice**

The closer a working model comes to its consultant in capability, the smaller the improvement that the consultation brings. The outcome also shifts from one kind of task to another, so a trial on the developer's actual workload is the way to judge the value. Both points apply to the advisor tool, the beta Claude API feature in which a faster executor model asks a higher-intelligence advisor model for a plan or course correction during generation.